**Q: Downloading works fine from my script, but the upload step and the final delete both fail with 403. The account has Claude Viewer. What's missing?**

Two permissions that Claude Viewer doesn't include. On Claude Models on Google Cloud (Anthropic managed), `POST /v1/files` is authorized by the IAM permission `files.create`, and `DELETE /v1/files/{file_id}` by `files.delete`. Of the predefined roles, only `roles/claude.user` and `roles/claude.admin` hold them. Your downloads succeed because `roles/claude.viewer` has `files.get`, one of the read-only permissions, and Google Cloud returns HTTP 403 for the two routes whose permissions the account lacks. Granting `roles/claude.user` on the Google Cloud project supplies both `files.create` and `files.delete`.